Signing in to Claude Code for the first time, a bootcamp student selects the login code shown in her browser, pastes it into the terminal and reads `That doesn't look like the full code`. She had selected only the characters before a symbol in the middle.

The fix is to copy the whole login code from the browser, including the `#` in the middle, and paste it again.

A second message, `OAuth error: Invalid code. Please make sure the full code was copied`, means that the login code expired or was truncated during copy-paste. For that one she presses Enter to retry and completes the login quickly after the browser opens. If the browser doesn't open automatically, typing `c` copies the full URL so that she can open it herself.